# Locating a finished subagent's own transcript

A Claude Code subagent keeps a transcript separate from the main session's, in a nested `subagents/` folder, at a path such as `~/.claude/projects/.../abc123/subagents/agent-def456.jsonl`. A hook that wants this file after the subagent finishes should read `agent_transcript_path` from the `SubagentStop` input. Reading `transcript_path` instead would lead to the main session's transcript, even though the event concerns a subagent.